Three pieces of a catering company's menu-costing tool need to see which files belong to one agent run: a TypeScript web backend, a small service that sends plain HTTP, and the operator's shell. The agent runs on Claude Managed Agents (beta), where each run is a session.

All three use the Claude Files API listing filtered by `scope_id`, which requires the beta header `managed-agents-2026-04-01`. The value is identical everywhere, while the way to supply it depends on the interface.

In the SDK, where `client.beta.files` does not add it:

```typescript
client.beta.files.list({ scope_id: session.id, betas: ["managed-agents-2026-04-01"] });
```

On raw HTTP, as a request header:

```
anthropic-beta: managed-agents-2026-04-01
```

In the `ant` CLI, as a flag:

```bash
ant beta:files list --scope-id <session-id> --beta managed-agents-2026-04-01
```

Outside this filtered listing, the Files API is out of beta and needs no beta header.